**Porting my code from one-message moderation to batches with Claude, and `assessment["violation"]` no longer makes sense. What changed?**

The two prompts request different JSON formats. In Anthropic's Python examples, both on `claude-haiku-4-5-20251001`, the single-message function `moderate_message_with_definitions` asks for a Boolean `"violation"` field saying whether that one message should be moderated. The batch function `batch_moderate_messages` asks for a `"violations"` key, plural, holding a list of the messages that contain violations, each identified by its `id`.

```python
# Single message
contains_violation = assessment["violation"]

# Batch
for violation in response_obj["violations"]:
    print(violation["id"])
```

Here `assessment` and `response_obj` are the parsed replies. Your batch code loops over a list where the old code tested one flag.